Recruiters who face thousands of resumes a day need help sorting through them, and that is the job Metaview says it does. The figure of thousands per day is the company's own claim about its work. Metaview is the company presented in the Code with Claude session on reviewing job applications, which carries the title "How Metaview built self-improving prompts for application review."